**Is there a course that goes with the Cowork one but covers the rest of Claude?**

Yes, "Claude 101." It is the companion course to the Claude Academy course "Introduction to Claude Cowork," and it teaches using Claude across all surfaces, meaning all the places where you can work with Claude.

The two courses differ in scope. "Introduction to Claude Cowork" centers on Cowork and on delegating real work to Claude, while "Claude 101" spans every surface. The Cowork course lists it among its learning paths for going deeper, together with "AI Fluency: Framework & Foundations," "AI Capabilities and Limitations" and the Claude use-case library.